**I've been writing longer and longer prompts for Claude Code and the answers still miss. What am I doing wrong?**

You are probably putting the effort in the wrong place. In Claude Code, supplying relevant context is more effective than elaborate prompting. Point Claude at the code that matters with @-references: `@file` for a single file, or `@directory/` for a folder. When something is broken, paste the error message or log output directly into the prompt.

A short request with the right references can look like this:

```
The login test is failing. Look at @src/auth/ and @tests/login.test.js.
Here is the error output:
<paste the error here>
```

The paths are examples, so substitute your own. The references and the pasted output do more work than another paragraph of instructions would.